# Migration checklist: moving a thinking-off workload to another platform

Code that sets `thinking.type` to turn off Claude's up-front reasoning on the Messages API depends on the pairing of model and platform. Work through these steps before moving it.

**1. Identify the exact destination.** Amazon Bedrock and Amazon Bedrock (bedrock-runtime) have separate support lists. So do Microsoft Foundry (hosted on Anthropic) and Microsoft Foundry (hosted on Azure).

**2. Find your model's row.** Group A is the Claude API, Amazon Bedrock (bedrock-runtime), Claude Platform on AWS, Claude Models on Google Cloud (Anthropic managed and Google managed) and Microsoft Foundry (hosted on Anthropic).

| Model | Group A | Amazon Bedrock | Foundry (hosted on Azure) |
| --- | --- | --- | --- |
| Claude Opus 5* | Yes | Yes | Yes |
| Claude Haiku 5.5* | Yes | Yes | Yes |
| Claude Sonnet 5.5* | Yes | Yes | Yes |
| Claude Opus 4.8 | Yes | Yes | Yes |
| Claude Sonnet 5 | Yes | Yes | Yes |
| Claude Haiku 4.5 | Yes | Yes | Yes |
| Claude Opus 4.7 | Yes | Yes | Not listed |
| Claude Opus 4.6 | Yes | Not listed | Not listed |
| Claude Opus 4.5 | Yes | Not listed | Not listed |
| Claude Sonnet 4.6 | Yes | Not listed | Not listed |

*At `high` effort or lower only.

**3. Match the value to the model.** On every platform above, Claude Opus 5 and Claude Haiku 5.5 take `disabled`, while Claude Sonnet 5.5 takes `between_tools`.

**4. Recheck if the move forces a model change.** A workload on Claude Sonnet 4.6 that heads to Amazon Bedrock, for example, needs a different model to keep thinking off. Look at the new model's `capabilities.thinking.types` in the Models API before sending traffic, since a value with `supported` equal to `false` produces a 400 error.